**Self-serve and sales-assisted upgrades from Claude Team to Enterprise**

The self-serve flow and the sales-assisted flow are the two ways to upgrade a Claude Team organization to an Enterprise plan. The sales-assisted flow runs through the Anthropic sales team and applies to organizations working with an Anthropic account executive on an invoiced or contracted agreement. The self-serve flow is the other route. Their steps and timing differ, so an organization should follow the instructions for the flow that matches its situation.